A team building a scheduling agent for a chain of gyms keeps a shared spreadsheet of who changed stored credentials and who archived workspaces. Entries are often missed, and a developer wants the record to come from AWS.

For Claude Platform on AWS, CloudTrail classifies each IAM action as a Management event (control-plane) or a Data event (high-volume, data-plane). Vault and webhook actions are Management events, because they hold secrets, namely vault credentials and webhook signing secrets, and benefit from default-on audit logging.

A second group is classed the same way as organization-scoped control-plane operations: workspace, external key, telemetry destination, compliance, and rate limit increase request actions. The team should look among Management events for actions such as `ArchiveWorkspace`, `RegisterKey` and `CreateAccountTelemetryDestination`. CloudTrail treats all other actions as Data events.